A great click-through rate (CTR) that sends people to a bad landing page produces nothing, even though CTR does reveal whether an ad's creative earns attention. Other metrics have blind spots too. The price of attention is captured by cost per click, which is silent on quality. The count of times an ad showed, called impressions, rewards cheap and worthless audiences. Spend gives the cost and nothing more by itself. These cautions are from the diagnostics reference that Anthropic includes with the ad-manager skill in its Small Business plugin.